Compare a greeting, a one-word typo fix and a request to audit a module, all sent while orchestration mode is on in Anthropic's Python example for the Claude API. The instructions given to `claude-opus-5-6` allow solo work on the first two, as a conversational turn and a trivial mechanical edit. The audit is substantive, so the default is to write and run a workflow of parallel agents and lean toward adversarial verification of the findings, at a higher token cost. The `Workflow` tool description calls this arrangement standing consent.